**My Claude Opus 5.6 coding agent gets cut off partway through long turns, even though the visible text is short. I thought `max_tokens` only limited the answer?**

On Claude Opus 5.6, thinking is counted against `max_tokens` as well, so a low limit can end a long turn early. Raise it. The suggested starting points are 128,000 for agentic coding, or 64,000 for other work at `xhigh` or `max` effort. Since yours is a coding agent, begin with 128,000.

With limits that high, stream the response. The parameter is `maxTokens` in the Java and PHP SDKs and `MaxTokens` in C# and Go.